**Q: I assumed that once our MDM profile has `bootstrapUrl` in it, Claude Desktop is pinned to our configuration server for good. Is there any way a user can get off it?**

There is one you should close. Even when the MDM profile carries the bootstrap keys, a user who signs in to any organization that uses the Enterprise Admin Console can move the device over to that organization's configuration. From then on, Claude Desktop stops contacting your bootstrap server (the HTTPS endpoint that serves each user's settings).

The fix belongs in the MDM profile itself: restrict the device to Claude Desktop on 3P, so that it is held to that one deployment mode.